**Is streaming purely a user-interface choice?**

*My nightly batch script has nobody watching, so I never stream. I want `max_tokens=40000` from Claude through the Anthropic Python SDK.*

At that size streaming is mandatory. The Python SDK requires it whenever `max_tokens` is above approximately 21k, whether or not anyone reads the output live. You can keep the non-streaming call and stay below the threshold, for example with `max_tokens=20000`, or you can switch to a stream:

```python
with client.messages.stream(
    model="claude-opus-5-6",
    max_tokens=40000,
    messages=[{"role": "user", "content": prompt}],
) as stream:
    for event in stream:
        if event.type == "message_delta":
            stop_reason = event.delta.stop_reason
```

In the streamed version, `stop_reason`, the field that tells why generation ended, comes from the `message_delta` event.